**Q: We're consolidating a Claude Sonnet 5 agent loop and a Claude Haiku 5.5 classifier onto Claude Sonnet 5.6. One fix list or two?**

The three biggest changes for Messages API code are shared. On Claude Sonnet 5.6, thinking can't be disabled, forced tool use (a tool choice of `any` or `tool`) returns errors, and edits to earlier turns return errors.

The two services differ on cost. The Claude Sonnet 5 loop keeps the same input and output prices, while the Claude Haiku 5.5 classifier moves to a higher price per token. For the Claude Sonnet 5 code, also account for effort, the parameter that controls how much the model thinks: the default goes from `high` to `medium`.